**Q: The numbers in my Claude Code `/reload-plugins` summary look wrong. It reports more skills than I have `SKILL.md` files, and more agents than my plugins define. Is that a bug?**

Probably not, because both counts are broader than you're assuming. The skills count covers every skill a plugin provides, which includes its `commands/` entries as well as its `SKILL.md` skills. A plugin with two entries in `commands/` and one `SKILL.md` skill contributes three to that number.

The agents count isn't limited to plugins at all. It is the number of agents loaded in the session, including ones that don't come from any plugin. Load failures are reported separately, with the added text `N errors during load. Run /plugin for details.`